**Payload diffing and cache diagnostics compared**

Payload diffing and cache diagnostics are the two methods for finding where a Claude API prompt-cache prefix broke. With payload diffing, you log consecutive request bodies and compare them yourself. With cache diagnostics, the server performs the comparison, and no payload logging is needed. Cache diagnostics is opt-in, through a `diagnostics` object sent on every request, and exists only on platforms that offer it.